A Go developer who attaches a PDF or a text document to a Claude API request needs neither a separate constructor for each kind of source nor hand-written `MediaType` and `Type` values. The Anthropic Go SDK fills in those two fields itself, and a single generic function takes whichever source struct describes the document. That function is `anthropic.NewDocumentBlock`:

```go
doc := anthropic.NewDocumentBlock(anthropic.PlainTextSourceParam{Data: "..."})
```